**Design review notes: onboarding runbook for Claude Models on Google Cloud (Google managed)**

The draft runbook covers a service that calls Claude through Claude Models on Google Cloud (Google managed), in which Google hosts Claude models as part of Agent Platform. Three comments follow.

**Comment 1: ordering.** The draft shows a sample request before any tooling is in place. Getting started on the Google managed offering goes the other way: install an SDK, and then send the first request. The SDK is the Anthropic SDK for the service's language. Since this service is written in C#, the client is `AnthropicVertexClient`.

**Comment 2: wrong access reference.** The access step sends readers to "IAM permissions for Claude Models on Google Cloud (Anthropic managed)". That reference documents the audit log types, roles and permissions of the other offering, the one where Anthropic operates the Claude API. The roles `roles/claude.admin`, `roles/claude.user` and `roles/claude.viewer` belong to that Anthropic managed offering. Our service needs Agent Platform IAM roles, because each offering is granted through roles of its own. If the team later moves to the Anthropic managed offering, that IAM reference becomes the right place to look up these details.

**Comment 3: first-request details.** The sample uses `claude-haiku-4-5-20251001`. For models earlier than Claude 4.6, the Google managed ID replaces the hyphen before the snapshot date with `@`, so the value should be `claude-haiku-4-5@20251001`. Add a note that this offering carries `model` in the URL and `anthropic_version` in the request body, and that streaming uses the separate `:streamRawPredict` endpoint.